**How do I keep my Compliance API Activity Feed consumer from breaking when Anthropic adds new kinds of events?**

Make the handler forward-compatible in three places. When an activity's `type` is one you don't recognize, pass it through instead of raising an error. Treat an unfamiliar `actor.type`, the value that says what kind of actor performed the activity, the same way. Finally, ignore any field your code wasn't expecting. The feed already produces hundreds of distinct activity types, each able to add fields of its own, and a handler built this way keeps working when new activity types ship.